The **Logs** page in the Claude Console lets you spot-check attribution for a single Claude API request. Open a request, and if it carried a user profile ID (the `uprof_` value for an end customer), the ID appears as **User profile**. The page lists Messages API requests from the last 30 days. It leaves out batch, Claude Code, Claude Agent SDK and Claude Managed Agents requests.